Suppose every request from an application to the Claude API opens with the same system prompt and tool definitions, unchanged down to the byte. To find out how much money is recoverable there, total what that repeated input costs today and reprice it as cache reads. Cache reads bill at some fraction of base input, and each Claude model has its own fraction, so a rate borrowed from another model gives a wrong answer. The resulting upper bound on savings is called the caching ceiling, the number used to rank prompt caching against other cost levers.